## One exception, two silent cases

Only one kind of bad streamed tool input announces itself in the Claude API's Python SDK: JSON that cannot be parsed at all, which raises `ValueError`. The other two kinds produce ordinary-looking objects. Input that was cut off yields a partial object, detectable because the turn's `stop_reason` equals `"max_tokens"`. Malformed JSON may yield an object that lost content without any warning, so the parsed input needs validation before the tool runs. All three cases follow from setting `eager_input_streaming` on a tool, which streams its input early and ends server-side validation for it.

```python
response = stream.get_final_message()
input_may_be_partial = response.stop_reason == "max_tokens"
```